Claude Platform is Anthropic's offering for developers who build Claude into their own products. It takes a developer from a first call all the way to production. Three things support that path: the API, Claude Console, and MCP. Claude Academy, the free learning site from Anthropic's education team, has learning material on Claude Platform.